**New release and new sandbox API in the same window**

Which comes first when a new self-hosted Claude Managed Agents release and the Agent Sandbox `v1beta1` move are both pending? On an older cluster, the whole release upgrade goes first, and the move waits until you're certain the release is staying. On a newer cluster, only the server chart is upgraded up front; the sandbox chart isn't upgraded with the upgrade guide's `helm upgrade` command, because your GKE version's migration path takes its place. "Older" means any version before GKE 1.36.3-gke.1767000, and "newer" means that version or later.